Data consistency, one of four groups in the competitive-analysis skill's quality checklist (Market Researcher plugin, Anthropic's financial-services repository), has three checks for Claude to run on a competitive analysis deck. Values from a source file must be extracted directly, not recalculated. A given metric must show the same value on every slide where it appears. Decimal precision must be the same as in the source. The source file is typically an Excel or CSV upload of competitor data.